Imagine a single GitHub Actions issuer registered with Anthropic, used by two teams that should act as different service accounts on the Claude API. Something must state which claims in a JWT lead to which service account and with what scope. Each team gets its own statement of that kind, and both hang off the same issuer, since one issuer may carry many. Splitting by namespace or permission level works the same way. In Workload Identity Federation, each such issuer-to-service-account link is a federation rule (`fdrl_...`).